**Which transparency log key type standard note tooling accepts**

Standard tlog-tiles tooling with support for ECDSA note keys, for instance Go's `github.com/transparency-dev/formats`, can take a `verifier_key` string from the beta Access Transparency transparency log when its base64 part starts with type byte `0x02` ahead of the DER public key. Checkpoint signatures by such a key are ASN.1 DER ECDSA P-256 signatures, computed over the SHA-256 digest of the checkpoint's note body. In the Compliance API's `log_keys` array, these entries have `algorithm` set to `ecdsa_p256_sha256`.